**Q: "List channel activity logs" shows up twice in the Zoom plugin's Team Chat tables. Is that a duplicated row? Also, what's `/chat/channels/events`?**

The two rows are separate Zoom Team Chat API endpoints that share a summary. In the Team Chat reference of the partner-built Zoom plugin for Claude (anthropics/knowledge-work-plugins), they differ in path, operation ID and tag:

- `GET /chat/activities/channels` is `listAllChannelActivityLogs`, under the Chat Channels tag.
- `GET /chat/channels/{channelId}/activities` is `listChannelActivityLogs`, under the Chat Channels (Account-level) tag.

Only the second path takes a `{channelId}`.

As for the events path, `PATCH /chat/channels/events` performs operations on channels. Its operation ID is `PerformOperationsOnChannels`, and it is listed under the Chat Channels tag.